A developer at a language-exchange service has a demo running: two people join, both faces appear and both are clearly talking. On her side there is only silence, and she cannot hear her partner.

According to the Video SDK troubleshooting reference in the Zoom plugin for Claude, a partner-built plugin in the anthropics/knowledge-work-plugins repository, the possible cause when a Zoom Video SDK user can't hear others is that audio has not been started. The solution is to make this call:

```
startAudio()
```

She checks whether her app ever calls `startAudio()` and adds the call if it is missing. The reference lists the reverse symptom, where others can't hear the user, as a separate entry with a different possible cause, microphone permission, so she confirms which direction the silence runs before changing code.